While drawing a diagram of his team's agent for new hires, a technical writer gets stuck on one arrow. If the agent now sends Claude only the latest messages, where does the rest of the conversation sit between one turn and the next?

His team uses message threads, the Messages API feature that Anthropic put into public beta on November 2, 2026. A thread is the conversation that the first request starts and that later requests add to. Anthropic says that between turns it holds each thread in memory, where the thread is encrypted and is not written to disk. That held thread is why later requests need only the new messages and the ID of the previous response. The writer can label the box "in memory, encrypted, not written to disk" and note that it expires 5 minutes after the last request.